**How a tool call is written in the March 2024 Claude LangChain tutorial**

Because Anthropic models have been trained on XML tags, as the Claude Cookbook's LangChain RAG agent tutorial of March 14, 2024 puts it, a request to run a tool takes the form of two tagged values in sequence. In that Python tutorial (langchain 0.1.11, with `claude-opus-5-5` as the LLM), the name of the tool comes first and its input comes second. The wrappers for these two values are `<tool>` and `<tool_input>`, giving this pattern:

```xml
<tool>{tool name}</tool>
<tool_input>{tool input}</tool_input>
```